**Worked example: a failed test run reaches a Claude Code hook**

Claude runs `npm test` through the Bash tool in Claude Code, and the command fails because a dependency is missing. The tool started and then failed, so the `PostToolUseFailure` hook event fires. The relevant part of the JSON input might look like this:

```json
{
  "hook_event_name": "PostToolUseFailure",
  "tool_name": "Bash",
  "tool_input": {
    "command": "npm test",
    "description": "Run test suite"
  },
  "tool_use_id": "toolu_01ABC123...",
  "error": "Exit code 1\nError: Cannot find module 'express'",
  "is_interrupt": false,
  "duration_ms": 4187
}
```

`tool_name` and `tool_input` are the same fields a `PostToolUse` hook receives. The failure details sit at the top level: `error` describes what went wrong, while `is_interrupt` and `duration_ms` are optional. Had the failing tool been an MCP tool, an `mcp_server` object would be present as well.

The `error` value opens with `Exit code 1` because the command ran and exited. For Bash and PowerShell, whatever the command printed follows that line in a single block that mixes stdout and stderr. When Claude Code cannot start the shell process, the exit-code line may be absent and only a failure message appears.

The value 4187 means the tool executed for 4,187 milliseconds. Time spent in permission prompts and `PreToolUse` hooks is not counted.

To help Claude recover, the hook returns `additionalContext`, a string placed in Claude's context next to the error. It is available on top of the JSON output fields that all hooks share:

```json
{
  "hookSpecificOutput": {
    "hookEventName": "PostToolUseFailure",
    "additionalContext": "The test run failed. Check whether dependencies are installed."
  }
}
```